**Our tenant cost report says one organization's amount is 43157.18 with currency USD. Did we really spend forty-three thousand dollars?**

No. In an Analytics API cost response to a Claude for Government tenant usage key (beta), `amount` is in US cents. Each row in `data` has a `cost` object like this:

```json
"cost": {
  "currency": "USD",
  "amount": "43157.180000",
  "list_amount": "43157.180000",
  "requests": 4698
}
```

That `amount` is about $431.57 of estimated cost. The object's four fields are `currency`, `amount`, `list_amount`, and `requests`. Keep in mind as well that `amount` leaves out usage on Anthropic-managed tiers, so it doesn't reflect that usage.